A finance analyst at an online shop is comparing reference material and wants to know what Anthropic's Operations plugin says about the standard for credit and debit card details.

The relevant entry is PCI DSS, the last of five rows in the "Common Frameworks" table of the plugin's compliance-tracking skill. The skill states that PCI DSS focuses on payment card data, and it names three key requirements: encryption, access control and vulnerability management. In the file, the row looks like this:

```
| PCI DSS | Payment card data | Encryption, access control, vulnerability management |
```

The columns are Framework, Focus and Key Requirements. The analyst can find the table in the GitHub repository anthropics/knowledge-work-plugins, where the skill is stored as `operations/skills/compliance-tracking/SKILL.md`.